# Code Review: A Forked Claude Code Skill That Promises Easy Undo

**Under review:** a Claude Code skill that rewrites imports across a repository. Its relevant setting is:

```yaml
context: fork
```

The author's note reads: "If the result is bad, run `/rewind` and everything goes back."

**Comment 1: the note is wrong for the default setup.** `/rewind` restores checkpoints, the restore points Claude Code keeps for files Claude edits. A forked skill runs as a subagent, and although subagents use Claude's file editing tools, their edits usually aren't captured in the session's checkpoints. Forks run in the background by default. For a background fork, as for a background `/code-review --fix` run or any other subagent that isn't a foreground fork, a rewind restores just the files Claude had already edited in the conversation. Everything else the skill rewrote stays rewritten until someone reverts it with version control, such as Git.

**Comment 2: run it in the foreground if rewinding matters.**

```yaml
context: fork
background: false
```

In the foreground, the skill edits the working tree during the user's own turn, so rewinding restores its edits in the usual way. A few situations run the fork in the foreground regardless of this setting.

**Comment 3: add a warning about manual edits.** Users often touch up files after a bulk rewrite. When Claude has used its file editing tools on a file in the conversation, restoring code can throw away changes that the user or another session made to it after the selected checkpoint. The note should tell users to commit or copy such files before restoring.